The IP Counsel Plugin, which lives in the `ip-legal` folder of Anthropic's claude-for-legal GitHub repository, has eleven skills for intellectual property practice. They are cold-start-interview, cease-desist, takedown, clearance, fto-triage, invention-intake, infringement-triage, ip-clause-review, oss-review, portfolio and matter-workspace. Each one has its own directory under `skills/` in the plugin's file tree, and every output is a draft for attorney review rather than a legal conclusion.